**Q: So with root-cause-capa, Claude opens my measurement file, looks it over and tells me whether the process was drifting?**

That is the approach the skill forbids. The first governing rule of the root-cause-capa skill in the Claude for Manufacturing plugin is "Compute, do not eyeball." Control limits, run rules and group comparisons are calculated in code, and the skill interprets the computed result. A finding of drift therefore has to come from the calculation, not from an impression of the file. The skill gives a practical reason: a claim that a process "was drifting," asserted from looking at a data file, is the first thing a quality manager will test and, in its words, "the fastest way to lose the room."